# Briefing: user preferences in Anthropic's Compliance API

**Subject.** Anthropic's Compliance API includes an endpoint, documented under the heading "User Preferences", whose job is to list the personal preferences of an organization's members.

**Request.** The endpoint is called with the HTTP method GET at this path:

```
GET /v1/compliance/organizations/{org_uuid}/user_preferences
```

The part in braces, `{org_uuid}`, is a placeholder for the organization whose members' preferences are being listed.

**Status.** This endpoint is in beta, and any description of it should carry that label.

**Response.** The response type is an object named `UserPreferenceListResponse`, which the API reference presents under the title "User Preference List Response". Anthropic describes the object as "The personal preferences a member of the organization has written in their settings." The content therefore originates with the members themselves: a person in the organization writes preferences in their settings, and this object is the form in which the Compliance API returns them.

**Reference location.** The documentation page is at https://platform.claude.com/docs/en/api/compliance/organizations/user_preferences, where the operation is titled "List organization members' personal preferences".